Seven named components are bundled in one Claude marketplace plugin for investment banking pitch work. Building and checking models falls to `comps-analysis`, `dcf-model`, `3-statement-model` and `audit-xls`. Presentations are handled by `deck-refresh` and `ib-check-deck`, while `pitch-agent` is described as the end-to-end agent. The plugin whose "What's included" list shows all seven is Pitch Agent.